**Q: Is there an endpoint that tells me a Claude model's token limits, or do I have to keep my own table?**

You can drop the table. The Claude Models API describes every available model, and each model comes back with three useful pieces of data: `max_input_tokens`, `max_tokens`, and a `capabilities` object. The first two are the token limits you are tracking by hand now. The `capabilities` object is how your code finds out which capabilities a given model supports. A routing layer, for instance, can read these fields from the Models API and check them before it sends a long prompt or turns on a feature for a particular model.